# How to roll out an LLM gateway for Claude Code

An LLM gateway receives Claude Code's model requests and forwards them to your provider. The rollout sequence has four steps, and it doesn't vary with the gateway product you pick.

**Step 1: Deploy the gateway and give it the provider credential.** Follow the gateway's own documentation for the deployment. The provider credential lets the gateway authenticate the requests that it forwards. That key stays server-side, and developers hold gateway credentials instead.

**Step 2: Issue a gateway credential to each developer.** One credential per person has two effects. Usage is attributed to the developer who generated it, and when someone leaves, offboarding means revoking that single credential.

**Step 3: Distribute the base URL and a credential.** Use a managed settings file together with your secrets tooling. `ANTHROPIC_BASE_URL` is the variable that points Claude Code at the gateway, and it can be placed in the `env` block of the managed settings file:

```json
{
  "env": {
    "ANTHROPIC_BASE_URL": "https://llm-gateway.example.com"
  }
}
```

If your organization has no settings distribution in place, developers set the variables themselves on their own machines.

**Step 4: Have every developer check for the configuration in Claude Code.** This check surfaces distribution problems early, before people depend on the gateway for their daily work.